Can a poll for recently active cloud sessions in the Claude Compliance API be limited to one project or one user? It cannot: organization is the only extra filter permitted. The poll also needs a lower bound on update time. These rules belong to `order_by=updated_at` on the remote session list, and breaking them yields a 400 `invalid_request_error`. A valid request pairs the ordering with `updated_at.gte` or `updated_at.gt` and adds, at most, `organization_ids[]`:

```text
GET /v1/compliance/apps/sessions/remote?order_by=updated_at&updated_at.gte={timestamp}&organization_ids[]={organization_id}
```